Startups do not usually get much support from AI companies, in the view of Rei Kuroda of the manga startup Orange. Kuroda named one exception, calling its sales, support and marketing teams "fantastic" and describing the team as "unique in that regard." The company in question was Anthropic, whose Claude models Orange uses to localize digital manga into English.